`client.beta()` groups the Claude Managed Agents methods in the Anthropic Rust SDK, and each of those methods attaches the beta header to its own request. Nothing in the calling code needs to name or set that header. The call below, where `params` is an `AgentCreateParams` value, is complete as written and has no header-handling step.

```rust
let agent_id = client.beta().agents().create(params).await?.id;
```